**Checking that access arrived after accepting the EFS terms**

Having confirmed the program requirements and accepted the terms in the Verification Portal, a Claude Platform company needs a way to tell that access came through. The check takes place in the Claude Console. Open platform.claude.com/settings/programs, the Programs page, and see what it displays. For Enterprise Frontier Safeguards (beta) and Enterprise Data Controls, access is in place once that page shows **Configure**.